**Before real traffic: one field to read**

Real traffic should wait if you can't confirm that your Claude Console bucket selection for Enterprise Frontier Safeguards (EFS, in beta) was saved. The first remedy is a repeat: reopen the workspace on the Data retention page and click **Save**, even though nothing was edited. Should that be unavailable or make no difference, your Anthropic account team is the next step. Success is visible in the workspace's side panel on the Workspaces page, where **My organization** appears as the value of **Case review by**.